The full model list for turning off thinking through the Messages API has ten entries. Claude Opus 4.8, Opus 4.7, Opus 4.6, Opus 4.5, Sonnet 5, Sonnet 4.6 and Haiku 4.5 are seven of them. Claude Opus 5, Haiku 5.5 and Sonnet 5.5 complete it, at `high` effort or lower only. This list holds on the Claude API, Amazon Bedrock (bedrock-runtime), Claude Platform on AWS, Claude Models on Google Cloud (both Anthropic managed and Google managed) and Microsoft Foundry (hosted on Anthropic).